Who should write the tests for a new feature in a multi-agent system? Anthropic's answer is the same agent that built the feature, since that agent already holds the context the tests depend on. The general rule behind the answer is that a task goes to a separate agent only if the context it needs can be truly isolated. Anthropic's January 2026 article "Building multi-agent systems: When and how to use them" calls this rule context-centric decomposition and rates it as usually effective.